**Q: MCP server misconfigured in Claude Code. How do I debug it?**

Start Claude Code with the MCP debug flag:

```
claude --mcp-debug
```

The claude-automation-recommender skill in the Claude Code Setup plugin (GitHub repository anthropics/claude-plugins-official) gives this command in its MCP reference as the way to identify configuration issues. MCP, the Model Context Protocol, is how these servers connect Claude to external tools and services. The same reference names the files where servers are configured: `.mcp.json` for a single project directory, which can also be checked into git for a team, and `~/.claude.json` for all projects.